**When a Zoom RTMS connection drops right after the handshake**

If a bot's connection to Zoom Real-Time Media Streams (RTMS) closes the moment the handshake is sent, two early suspects are the signature and the timestamp. The signaling WebSocket handshake uses an HMAC-SHA256 signature, so compare how the bot generates it against the Zoom docs. Then confirm that the timestamp is current, because a stale one is a listed cause to rule out. The partner-built Zoom plugin, in Anthropic's knowledge-work-plugins repository, describes this symptom and these checks in its RTMS Bot guide under "Signaling Handshake Fails".